**Q: Am I right that Sentry has two separate kinds of alert, one tied to a project and one to the whole organization?**

Yes. The sentry-api skill's reference in Anthropic's claude-tag-plugins repository calls them issue alerts and metric alerts.

Issue alerts are rule-based and per project, at `/api/0/projects/{org}/{project}/rules/`. Their body has `conditions[]`, `filters[]`, `actions[]`, `frequency` and `actionMatch`.

Metric alerts set a threshold on an aggregate and are org-scoped, at `/api/0/organizations/{org}/alert-rules/`. Their body has this shape:

```
{"name","dataset","query","aggregate","timeWindow","thresholdType","triggers":[{"label","alertThreshold","actions":[...]}]}
```

Both collection paths accept GET and POST. Adding `{rule_id}/` to either path addresses one rule, which accepts GET, PUT and DELETE.